**After a name swap on GitHub, what do I send for the old repo, the new one, or both?**

*My Claude Tag Bundle had write access to `acme/api`. It's now `acme/api-v1`, and a different repo is called `acme/api`.*

Choose the write access list for Update Bundle Repositories by goal:

* **Original only:** `["acme/api-v1"]` changes nothing, so the Bundle keeps the renamed repository.
* **Both:** `["acme/api", "acme/api-v1"]` grants the two repositories.
* **Newcomer only:** this takes two requests. Send both entries first, then send `["acme/api"]` in the next one.

Skipping the first step fails. Sent straight away, `["acme/api"]` returns `repository_renamed`, with `acme/api` mapped to `acme/api-v1`. The Claude Tag API is in beta, and only Claude Enterprise organizations have it.